An immunologist working on her laptop gets a memory error while using a single-cell dataset with scvi-tools, and she notices that she kept every gene. The data preparation reference for the scvi-tools skill in Anthropic's Bio-Research plugin names too many genes as the cause of a memory error, and its solution is to subset to highly variable genes (HVGs) first. It says scvi-tools works best with 1,500-5,000 HVGs. For multi-batch data, it recommends selecting them from raw counts and then cutting the AnnData object down:

```python
sc.pp.highly_variable_genes(
    adata,
    n_top_genes=2000,
    flavor="seurat_v3",
    batch_key="batch",
    layer="counts"
)
adata = adata[:, adata.var['highly_variable']].copy()
```

Here `sc` is scanpy. After the last line, only the genes flagged in `adata.var['highly_variable']` remain.